**The cheapest correct answer in an August 2026 eval**

At $0.0009 per correct answer, one model beat the $0.0025 of Claude Sonnet 5 and the $0.0061 of Claude Opus 5, and that model was Claude Haiku 4.5. All three had answered 50 of 50 report-extraction cases correctly after a prompt fix, so price per correct answer (cost per completed task) decided the choice. The figures came from Claude Academy's demo for the fictional consultancy Meridian and used August 2026 standard prices. Expect different outcomes with newer models.